Avoiding a charge for another billing period of Claude depends on acting early enough. Cancelling a few hours before the next billing date is inside the cutoff, because the cancellation has to happen 24 hours or more before that date. Subscribers on the Claude Pro, Max, and Ultra plans can cancel at any time, but this 24-hour rule is the one to follow when the goal is to skip the upcoming charge.